**Need GitHub linked to Claude while ZDR is on? Who to ask**

Some organizations need the Claude GitHub App linked to their Claude organization but are blocked because zero data retention (ZDR) is enabled for Claude Code. Editing GitHub roles or permissions won't remove the block, nor will reconnecting GitHub. The next step is a conversation about how ZDR is configured for the organization, and that conversation happens with your Anthropic account team.